When a Claude Enterprise organization adds a remote MCP server for its members, the beta Claude Connectors API calls the result a Connector. The term applies whichever route the server took: someone picked it from the connector directory in claude.ai, someone entered its URL as a custom connector, a Connector Request was approved, or Anthropic added it. `GET /v1/organizations/connectors` lists Connectors of all four origins.